**What the Asana connector's listing claims**

The Asana connector, according to its Claude marketplace listing, lets users coordinate work across teams "while connecting AI insights to real deliverables." The same listing presents it as a complement to an Asana workspace and says that it brings 30+ tools for work management. Those tools are described as operating alongside the workflows that a team already has.